**What does `external_storage_in_workspace_policy` mean, and does it need a call to Anthropic?**

You can clear this one within your own organization. The code appears in `error.details.error_code` when an Admin API delete of an External Storage fails because your organization's policy lists the bucket. An External Storage is Anthropic's record of your Google Cloud Storage bucket for customer-owned storage in Enterprise Frontier Safeguards (beta).

Remove the bucket from the policy in the Claude Console, then send the delete again. The usual condition still applies: the record can be deleted only if no workspace has ever used it. The other delete error, `external_storage_in_use`, is the one that calls for your Anthropic account team, since it means that a workspace has used the bucket.